**I rewrite URLs in my `execute` override before calling super. My URL policy will still catch a bad rewrite, right?**

It won't. In the beta browser toolset of the Anthropic Python and TypeScript SDKs, the configured checks come first: the URL policy, the file policy, and `confirm`. Only afterward does the code that sits ahead of your call to the parent's `execute` run. You're allowed to change the input at that point, but the SDK does not put the modified input through its checks a second time.

In your case the policy evaluated the URL that Claude supplied, and the rewritten one goes on unchecked. If a rewrite could produce something you'd reject, test it in the override and raise `ToolError` (throw it in TypeScript) to refuse the call.